**Q: I'm new to building on Claude Platform. I know exactly how I want Claude's replies to sound, but I can't seem to explain it in the prompt. Is there another way?**

Show Claude instead of explaining. Add a few examples of good replies to your prompt, and Claude can pick up the format and tone from them. This helps most when a style is hard to put into words.

Think of a coworker who will answer emails in your name while you're on vacation. You could describe how you write, but it's easier to share a few replies you've sent so that your coworker can read them and match your style. Examples in a prompt help Claude in the same way.